# Pull Request: Stop Forcing the Ticket-Routing Tool

**Summary.** This change moves our Claude API triage agent from a forced tool call to `tool_choice` `auto`. The `tool_choice` setting controls whether Claude must call a tool; `any` and `tool` force a call.

**Why.** The agent uses adaptive thinking, in which Claude reasons when a request calls for it. Forcing the call gave us responses that opened directly with the call and contained no thinking block, so tickets were routed without prior reasoning. Forcing also limits our model options, since models without forced tool use support reject it on every request. Extended thinking (deprecated) is no way out: it answers `any` or `tool` with a 400 error. Both thinking types accept `auto` and `none`.

**What changed**

1. `tool_choice` is now `auto`.
2. The prompt states when to call the routing tool.
3. Strict tool use now guarantees the shape of the tool's input. Structured outputs is the other feature for guaranteeing shape, and we may adopt it for the final answer.

**What reviewers should expect**

- Claude may make a remark before the call. It arrives as a `text` block, or on some models as a progress update inside a `thinking` block.
- Reasoning between calls always comes in thinking blocks on Claude Opus 4.7, 4.8, 5, 5.5, and 5.6; Claude Sonnet 5.5 and 5.6; Claude Fable 5, 5.1, and 5.2; and Claude Mythos Preview, 5, 5.1, and 5.2.
- The first request after user input typically holds most of the reasoning.

**Not included.** We left effort alone. A request that only handles tool results can skip thinking at every effort level, `xhigh` and `max` included.